A `failed` result is either appended to `messages` or swapped in for an earlier block. This concerns async tool calls on the Claude Messages API, which get a `"running"` result first and may be ended early. Look at the call's last result. When no response from Claude comes after it, the `failed` result takes its place instead of becoming a second result. One warning applies: if the block being replaced is a progress update, copy its output into the `failed` result, or that output is lost.